Two sets of instructions for upgrading an Anthropic SDK package across a major version may not always agree. The conflict has a fixed resolution: follow the version found in the SDK's own GitHub repository, since it is the authoritative change list and overrides any other upgrade document. That repository document is the SDK major-version upgrade guide, and its subject is upgrading the SDK package itself.